**Q: We have a hand-rolled HTTP client for the Claude API, streaming parser included. What URL do we point it at for Claude in Amazon Bedrock, and must the payload change shape?**

The Messages API endpoint for Claude in Amazon Bedrock follows this pattern, with your AWS region in place of `{region}`:

```
https://bedrock-mantle.{region}.api.aws/anthropic/v1/messages
```

For `us-east-1`, that gives `https://bedrock-mantle.us-east-1.api.aws/anthropic/v1/messages`. The request body has the same shape as on the Claude API, with fields such as `model`, `max_tokens` and `messages`, and streaming uses standard server-sent events (SSE). Authentication is AWS-native: either sign each request with AWS credentials or send a bearer token. An example model ID on this endpoint is `anthropic.claude-opus-5-5`.